To keep per-document costs predictable, a legal-translation service caps the model's reasoning at a fixed token count for contracts and switches reasoning off for cover letters. Pointed at Claude Fable 5.2, both request types come back as 400 errors.

Adaptive thinking is always on for Claude Fable 5.2, and the Messages API rejects both of the service's settings. `thinking: {"type": "enabled"}` with `budget_tokens` returns a 400 error, and so does `thinking: {"type": "disabled"}`.

Two forms are valid. The request can omit `thinking` altogether, or it can send this:

```json
"thinking": {"type": "adaptive"}
```

Effort replaces the cap and the off switch as the control for thinking depth. Its levels are `low`, `medium`, `high`, `xhigh`, and `max`, with `high` as the API default. The service can choose a lower level for cover letters and begin contracts at `high`.